**How to give every Remote Control session the same settings (Claude Code 2.1.321)**

The command `claude remote-control` starts Remote Control sessions, which clients connect to. Version 2.1.321 of Claude Code added a way to apply one settings file to all of the sessions it starts.

1. Put the settings you want in a file.

2. Pass that file when you start the command:

   ```bash
   claude remote-control --settings <file>
   ```

   Each session that this command starts gets the file's settings.

3. Restart after any edit. If the file changes while `claude remote-control` is running, no new session starts until you restart `claude remote-control`. When new sessions stop appearing after you edited the file, a restart is the fix.

4. Make sure each session begins in the right folder. As of 2.1.321, a Remote Control session stays in the folder where it was started, and a connected client can no longer move it to a different folder.

If you also run sessions in the Code tab of Claude Desktop, a related limit changed in the same release. A Code tab session can send messages to your other sessions, and after a certain number it waits until you type again. That number went from 10 to 20 in 2.1.321.